Three core capabilities of the Model Context Protocol (MCP) were deprecated together: telling a server which directories or files to work on, letting a server ask the client for an LLM completion, and sending structured log messages from server to client over the protocol. Their names are Roots, Sampling and Logging. One proposal covers all of them, SEP-2577, which dates from 2026-04-14 and has reached Final status. Existing implementations keep working while the deprecation period lasts.